The event inbox flow in an always-on agent begins with the handler, usually an HTTP endpoint, which writes a new event to the inbox and wakes the worker. As Anthropic's guide "Building always-on agents" describes it, the worker reads whatever is pending, passes the events to the agent loop, waits for the run (the period of work) to finish, and marks the events done. Events that continue earlier work, such as a reply from the user, resume an existing session, meaning the transcript of messages and tool calls. Everything else starts a new session.